Path-aware authorization server metadata discovery was a fallback that Claude.ai used before January 8, 2026, according to a draft announcement in Anthropic's anthropics/claude-ai-mcp repository. It came into play when Claude.ai connected to a Model Context Protocol (MCP) server requiring OAuth authentication and Protected Resource Metadata (PRM) discovery failed. Claude.ai would then append the MCP server's path to `/.well-known/oauth-authorization-server`, producing a location such as:

```
/.well-known/oauth-authorization-server/v1/mcp
```

The draft states that this fallback has been removed.